# Dispatch in Claude Cowork: a retired feature

Dispatch was a feature associated with Claude Cowork that connected two devices. A person sent Claude a message from their phone, and Claude carried out the work on that person's computer. The phone was the place where the request was written, and the computer was the place where the work happened.

Two points about its status matter when the name comes up today. First, Dispatch was offered as a limited beta feature. Second, Dispatch has been retired. Any description of it belongs in the past tense, and it is no longer a feature to recommend to someone who wants to direct work on a computer by messaging Claude from a phone.

Consider a person who finds an old note from a colleague that reads, "Use Dispatch to message Claude from your phone while it works on your computer." The note correctly describes what the limited beta did, but it is out of date, because the feature it names has since been retired.

People who used Dispatch tend to have two follow-up questions: how to hold on to their Dispatch memory and chats, and where to do their work now. Both are answered in a Claude support article titled "What happened to Dispatch in Claude Cowork," available at https://support.claude.com/en/articles/13947068. That article is the place to send a former Dispatch user.